**Detecting a layer that rewrites history in transit**

A serializer, a piece of SDK middleware or a proxy can alter conversation history that application code left untouched. On models with preserved thinking, such as Claude Opus 5.5, the Claude API compares the history as sent against each thinking block's signature, so such a change can cost the block. The telltale sign is a drop on a request where no edit was made on purpose. That is what the unedited, or honest, replay in the `drop_block_probe.py` self-test reveals when it reports a dropped block.